**Q: I'd love a little dashboard showing how much each subagent read, searched and edited. Does the TypeScript Agent SDK hand me any breakdown, or only a total tool count?**

There is a breakdown. When the `Agent` tool returns an `AgentOutput` with `status: "completed"`, it can include a `toolStats` object alongside `totalToolUseCount`. That object reports `readCount`, `searchCount`, `bashCount`, `editFileCount`, `linesAdded`, `linesRemoved` and `otherToolCount`, all numbers, plus an optional `frameCount`.

`toolStats` itself is optional and exists only on the completed variant, so guard it:

```typescript
import type { AgentOutput } from "@anthropic-ai/claude-agent-sdk/sdk-tools";

function printStats(result: AgentOutput) {
  if (result.status === "completed" && result.toolStats) {
    const { readCount, searchCount, linesAdded, linesRemoved } = result.toolStats;
    console.log(readCount, searchCount, linesAdded, linesRemoved);
  }
}
```